Data Agent Kit Starter Pack includes workflow orchestration among its skills for data engineers on Google Cloud. Its listing in the Claude marketplace names four Google Cloud services across which the plugin orchestrates end-to-end data workflows: BigQuery, Spanner, BigLake and Dataproc. Users request this work with natural language prompts in their preferred coding agent.